The `inbox-searcher` subagent in Anthropic's email-agent demo (repository anthropics/claude-agent-sdk-demos) has five listed triggers in `email-agent/agent/CLAUDE.MD`. The demo's agent is told to use it when the user asks to find specific emails or types of emails; when complex multi-criteria searches are needed; when emails must be discovered through progressive refinement; when looking for emails related to a topic, sender, date range or content; and when a comprehensive search across the entire email history is needed.